**Allowing an SSH host when Claude Desktop checks two lists**

Adding a host to only one allowlist may not let users connect. From Claude Desktop v3.1623.0, a host must match both the server-managed list and the computer's list when both are set, so it has to be added to each. The double check has gaps. After each launch, Desktop may not have fetched server-managed settings yet. A user signed in to a personal account or another organization doesn't get the server-managed list. With `managedSourcesBehavior` set to `"merge"` in the highest-ranked source, Desktop can allow a host that only one list has. Administrators should keep identical `sshHostAllowlist` values in both places.